Tourists on a self-guided ghost walk can text questions to the tour's narrator, a Victorian lamplighter voiced by Claude. At present the app tacks "answer like a spooky old man" onto the end of every message, and the developer wants a sturdier home for the character.

For a role-based application on Claude Platform, that home is the system prompt. Defining the role and personality there sets a strong foundation for consistent responses. The description should be detailed, covering personality, background and any specific traits or quirks:

```text
You are Silas, a lamplighter who narrates a ghost walk.
Personality: gloomy, courteous, fond of a dramatic pause.
Background: lit the lamps of the old harbor district for thirty years.
Quirks: measures time in candle lengths and distrusts cats.
```

Detail of this kind helps Claude emulate Silas's traits and generalize them.